An automated upgrade has just finished on Tomasz's Model Context Protocol (MCP) server for a small accounting firm, and he wonders which lines still need a human.

The upgrade was the MCP TypeScript SDK v1-to-v2 codemod, a tool that rewrites code automatically. The mcp-builder skill's Node/TypeScript SDK v2 guide, in the anthropics/skills repository, lists two commands to follow it:

```bash
npx @modelcontextprotocol/codemod@latest v1-to-v2 .
grep -rn '@mcp-codemod-error' .   # Spots the codemod could not rewrite safely
npx tsc --noEmit
```

The `grep` line answers Tomasz's question. The codemod leaves the marker `@mcp-codemod-error` at spots it could not rewrite safely, and the recursive search prints each one with its line number. Those are the places he fixes himself. The guide's sequence then ends with `npx tsc --noEmit`, which runs the TypeScript compiler over the migrated project.